Running a smart report on the new unified Claude experience comes down to one choice during setup. The experience, available on Enterprise plans, merges chat and Cowork so that members no longer pick between them before starting. At the step where the products to run the report for are chosen, select "Chat and Cowork unified" to point the report at it.